**Q: My agent loop added a system message to lower effort, then sent back tool results. Does the new level begin on that tool-result turn? And how long does it last?**

It does not begin there if the turn contains nothing except `tool_result` blocks. With per-message effort (a Claude API beta in which a system message sets a new effort level), the level starts at a `user` turn that has new input. A turn made up only of tool results is not counted as new input, so the change waits for a `user` turn that brings some.

After it starts, the level persists. It applies until a later message changes it, so you do not need to add a fresh effort message for each turn that should run at the same level.